**Falling back to `workspace_user` in the default workspace**

A service account ends up with the implicit `workspace_user` membership once its explicit default-workspace row is deleted, so it stays a member of the default workspace instead of leaving. A further DELETE against that implicit membership returns 200 and has no effect. In the Claude API, this reversion comes from the beta organization API endpoint Remove Workspace From Service Account, called as `DELETE /v1/organizations/service_accounts/{service_account_id}/workspaces/{workspace_id}`.